**Headers and curl call for List Federation Issuers**

The Claude API's List Federation Issuers endpoint accepts an optional `anthropic-version` string header. The documented curl example sets it to `2026-10-21` and sends a bearer token:

```bash
curl https://api.anthropic.com/v1/organizations/federation_issuers \
    -H 'anthropic-version: 2026-10-21' \
    -H "Authorization: Bearer $ANTHROPIC_API_KEY"
```

Despite the variable name `ANTHROPIC_API_KEY`, the value must be an OAuth access token with the `org:admin` scope. Admin API keys are not accepted by this endpoint.